`max_tokens: 0` on a Claude Messages API request runs prefill, the processing of the input prompt, and generates nothing. The prompt cache is written at the request's `cache_control` breakpoint, and the call returns immediately with `content: []`, `stop_reason: "max_tokens"` and a populated `usage` block. Sent at startup or on an interval, it removes cache-miss latency from the first real request. The setting returns an `invalid_request_error` with `stream: true`, `thinking.type: "enabled"`, `output_config.format`, a `tool_choice` of `{"type":"tool"}` or `{"type":"any"}`, or inside a Message Batches request.